HIPAA readiness, offered on Claude Platform on AWS, is turned on from the **HIPAA compliance** card in the Claude Console. The person doing so must be signed in with the Admin role. The organization must hold an active private offer for Claude Platform on AWS and must not have a Zero Data Retention (ZDR) arrangement. Enabling it is a one-way step: the configuration is permanent, and an administrator has no way to disable it later.